Anthropic's financial services plugins for Claude are designed as starting points that a firm can tailor. There are two ways to do it: ask Claude to customize a plugin for your firm, or edit the plugin files in your own copy of the repository. You can add your firm's terminology, processes, and formatting standards to skill files, swap or add MCP (Model Context Protocol) connectors to point at your data providers, and adjust workflow instructions to reflect how your team does analysis.